Line 2 missed its target yesterday, and a process engineer wants to see which cell and product fell short, and which part of the line's effectiveness score dragged it down.

The Today panel of the morning-plant-pulse dashboard, in Anthropic's Claude for Manufacturing plugin, gives him two consecutive sections. Output against plan is broken out by line, cell and product, with variances. Rows that are provisional are marked as such, and the proposed normalizations are listed.

The OEE section follows, reported per asset or per line. Its three components (availability, performance and quality) each get a separate column, so he can see which one is low and not only the combined figure. A line stating the quality convention is printed under the table.